**Q: Porting a Claude Agent SDK agent from TypeScript to Python. What's the equivalent of `outputFormat`, and what do I check before trusting the JSON?**

The Python option is `output_format`, set on `ClaudeAgentOptions`. With `todo_schema` holding your JSON Schema as a dict:

```python
import asyncio
from claude_agent_sdk import query, ClaudeAgentOptions, ResultMessage


async def main():
    try:
        async for message in query(
            prompt="Find all TODO comments in this codebase and identify who added them",
            options=ClaudeAgentOptions(
                output_format={"type": "json_schema", "schema": todo_schema}
            ),
        ):
            if (
                isinstance(message, ResultMessage)
                and not message.is_error
                and message.structured_output
            ):
                print(message.structured_output)
    except Exception as error:
        print(f"Session ended with an error: {error}")


asyncio.run(main())
```

Import `query`, `ClaudeAgentOptions` and `ResultMessage` from `claude_agent_sdk`. Read the data only when three things are true: the message is a `ResultMessage`, `is_error` is false, and `structured_output` has a value. The agent remains free to use tools before it answers. Keep the `try`/`except`, because a single-shot `query()` raises after it yields an error result.